`inferenceFoundryTenantId`, `inferenceFoundryClientId` and `inferenceFoundryAuthFlow`, the Entra ID sign-in keys for Claude Desktop on 3P with Microsoft Foundry, can be set through the Enterprise Admin Console, an MDM profile or a bootstrap server. Delivery by bootstrap server carries a condition: `inferenceFoundryResource`, `inferenceFoundryTenantId` and `inferenceFoundryClientId` are among the keys that require user consent. Users may therefore see a one-time approval dialog, depending on how `bootstrapUrl`, the bootstrap server's address, reached the device.